A smart report in Claude Enterprise is an analysis of how one team works in Claude. Running it starts with three choices: the team, a date range, and the products to include. Claude then analyzes a sample of that team's transcripts and groups the work into workstreams. Anthropic described this process in its October 28, 2026 announcement that smart reports were generally available.